When a Claude Enterprise organization already knows a Plugin's ID and wants that single Plugin's record, it sends a `GET` request with the ID in the URL path and receives a `BetaPlugin` object back. The path is `/v1/organizations/plugins/{plugin_id}`, and the operation is named Get Plugin in the Claude Plugins API. Organizations on Claude Platform (Claude Console) and organizations that have HIPAA readiness enabled have no access to this API.